# Troubleshooting: billing questions when a Team plan takes the scientists discount

These entries concern the Claude Team plan for scientists, a discounted Claude Team subscription for verified academic and non-profit research groups, when its pricing is applied to a Team plan that already exists.

**"We have a Team plan and we do academic research. Why are we still on standard pricing?"**
Having a Team plan does not give a group the discount. You first need to be verified as eligible for the discounted plan. After that, you apply the pricing yourself, and the plan you apply it to must be one that you manage.

**"We prepaid for a year, applied the discount mid-term, and no refund has arrived."**
No refund is coming to your original payment method. The unused portion of the prepaid annual term is converted to a credit, and that credit is held on your workspace's billing account for use against later invoices.

**"Our monthly invoice says $0. Is that an error?"**
Look at your seat types. Standard seats on this plan are priced at $0 per user per month, so a workspace made up entirely of Standard seats receives monthly invoices of $0. That result is expected.

**"The credit balance has not gone down."**
This follows from the $0 invoices. In a workspace with only Standard seats, nothing is being charged, so the credit from the unused annual term waits on the account. It starts to be used when a charge is generated. Adding Premium seats, which cost $15 per user per month and provide five times more usage and higher limits for long-running analyses, is one example of such a charge.